**Restricting what shell commands can touch**

A shell command that Claude Code runs, and any child process that it starts, can have its file and network access limited by the operating system. The limit covers Bash, PowerShell and Monitor tool commands. The paths and domains in effect come from the feature's own settings combined with those in the permission rules in settings. The feature is sandboxing, and it should not be treated as a security boundary.